**Zoom Meeting SDK errors 102011, 102012 and 102014**

Error 102011 in the Zoom Meeting SDK means that the client version is lower than the minimum required. Error 102012 is its opposite: the client version is higher than the maximum allowed. The partner-built Zoom plugin's Windows troubleshooting guide, written for SDK v6.7.2.26830, gives the same solution for both, which is to download the latest SDK. Error 102014 means that the conference token expired, and its solution is to get a new token.